**Six configuration keys with two names in Claude Desktop on 3P**

Claude Desktop on 3P, the third-party deployment of Claude Desktop, is controlled through managed-configuration keys. Six of those keys received new names in Claude Desktop 19.28495.0. Each earlier name began with `cowork`.

| Newer name | Earlier name |
| - | - |
| `allowedEgressHosts` | `coworkEgressAllowedHosts` |
| `taskSessionRetentionDays` | `coworkSessionRetentionDays` |
| `workspaceVmDiskSizeGB` | `coworkVmDiskSizeGB` |
| `workspaceVmIpv6Enabled` | `coworkVmIpv6Enabled` |
| `workspaceVmEdrPackagePath` | `coworkEDRIntegration` |
| `workspaceVmEdrVendorId` | `coworkEDRIntegrationVendor` |

The mapping is not a simple prefix swap, so each pair has to be looked up. `coworkEDRIntegration` became `workspaceVmEdrPackagePath`, and `coworkEgressAllowedHosts` changed its word order on the way to `allowedEgressHosts`.

Which name works depends on the app version. A release older than 19.28495.0 needs the earlier name. Later versions read both, and the earlier names have no end date, so a configuration written with `coworkVmDiskSizeGB` keeps working on an updated device. The diagnostic report shows the earlier names. An administrator who wrote `taskSessionRetentionDays` should therefore look for `coworkSessionRetentionDays` when reading that report.

One kind of deployment should stay with the earlier names. When a Claude apps gateway serves an organization's Claude Desktop settings, the six keys belong there in their `cowork` form. The gateway passes a newer name on without checking its value, so writing `allowedEgressHosts` in place of `coworkEgressAllowedHosts` gives up that check.